**Code review question: a Ruby pull request upgrades us to Claude API version `2026-10-21`, runs without exceptions, and leaves `client.models.retrieve` with its `betas:` keyword. Approve?**

Request a change. In the Ruby SDK for `2026-10-21`, `client.models.retrieve` and `client.models.list` no longer take `betas:`, but Ruby stays quiet about it. No error is raised, and the request goes out without the `anthropic-beta` header, so an exception-free run proves nothing here. Both calls need to move to `client.beta.models`, which has the same methods and does send the header:

```ruby
# Runs, but sets no anthropic-beta header
page = client.models.list(betas: [beta])

# Sends the header
page = client.beta.models.list(betas: [beta])
```

Ask the author to check what consumes the result as well. The beta methods return `Anthropic::Beta::BetaModelInfo`, while the non-beta ones return `Anthropic::ModelInfo`.